A product manager wants one screen per customer conversation, showing the audio, the route the call took and the live events around it. Her engineers say the pieces come from different places and are hard to match up.

The phone reference in the Zoom plugin for Claude (partner-built, in the anthropics/knowledge-work-plugins repository) lists this as a common difficulty: tying Zoom Phone recordings, call path and history, and webhook events to one interaction. Its answer is to persist all call identifiers emitted at each lifecycle phase of the call and to build a correlation table keyed by the team's own internal interaction ID. It warns not to rely on a single identifier across all endpoints. The correlation IDs it names for troubleshooting are `call_id`, `call_history_uuid`, `call_element_id` and the recording ID.